Each free-tier user of a music-mastering app gets one render per conversation. The render takes minutes, so the app uses async tools on the Claude Messages API: it answers the call with `status: "running"` and sends the outcome later. Now the developer must block a second render.

Deleting the custom tool's definition is out, because later requests in the conversation would return a 400 error. Keep the definition and withdraw the tool with a `tool_removal` block, part of mid-conversation tool changes, which is in beta.

On a model without mid-conversation tool changes, answer any further call with a `failed` result saying that the tool is no longer available:

```json
{
  "type": "tool_result",
  "tool_use_id": "toolu_09",
  "content": "The render tool is no longer available.",
  "status": "failed"
}
```

A `failed` result's `content` must be text and can't be empty, and the block can't also have `is_error`.